**Q: Won't calling Claude to add context slow down every search? We looked at HyDE and the extra latency put us off.**

Contextual Embeddings put that work at a different stage. In this technique, described in the Claude Cookbook contextual retrieval guide (September 13, 2024), Claude writes a brief description situating each chunk in its source document, and the description is embedded along with the chunk. The contextualization happens once, at ingestion time, while you build the vector database. It is not repeated for each query.

HyDE (hypothetical document embeddings) and techniques like it add latency to every search. With Contextual Embeddings the expense is a one-time cost of building the database, and prompt caching of the full document is what makes that ingestion step practical.